A game developer named Yuki learns fastest from a working sample. She has one Claude Code plugin copied to `my-marketplace/plugins/my-first-plugin` and wants a complete catalog file to adapt for her studio.

The file she needs is the `marketplace.json` of a Claude Code plugin marketplace, which lists plugins and where to fetch each one. She saves this at `my-marketplace/.claude-plugin/marketplace.json`:

```json
{
  "name": "my-marketplace",
  "description": "Plugins for my team",
  "owner": {
    "name": "Your Name"
  },
  "plugins": [
    {
      "name": "my-first-plugin",
      "source": "./plugins/my-first-plugin",
      "description": "A greeting plugin to learn the basics"
    }
  ]
}
```

The file requires `name`, `owner` and `plugins`, and each entry in `plugins` needs `name` and `source`. The `source` is a path from the marketplace root, the directory that contains `.claude-plugin/`. To list a plugin of her own, Yuki substitutes its directory and its `name` wherever `my-first-plugin` appears.